Scrap still gets priced in a plant's overnight report when no cost-per-hour for downtime is on hand, but downtime does not. In that situation Claude is told to put a price on scrap alone and to state that downtime is unpriced, so the reader knows which loss the figures leave out. This fallback is set by `morning-plant-pulse`, the skill in Anthropic's Claude for Manufacturing plugin that produces the morning production report.